A ski resort generates its morning snow report with an agent and removes the job once the report is posted. On some mornings the removal step crashes, and rerunning it a moment later succeeds.

The job is a Claude Managed Agents session, and the crash is a timing race. The session's SSE (server-sent events) stream emits `session.status_idle` slightly before the status you can query reflects it. A client that leaves its loop on idle and immediately calls `sessions.delete()` or `sessions.archive()` will intermittently get a 400 with "cannot delete/archive while running."

In the TypeScript SDK, the fix is to call `client.beta.sessions.retrieve(session.id)` repeatedly and proceed only once `status` is something other than `running`. If it is still `running` after the polling window, skip the cleanup. While a workflow run is open, the status is not enough, because a 400 is possible even at `idle`.